**Our team made a new Claude Console workspace today. The older workspaces export traces to our observability tool, but Messages API calls from this one produce nothing. Is export set per workspace?**

Coverage is what matters. The Claude API sends OpenTelemetry spans to a *destination*, a setting that holds your platform's OTLP endpoint and how to authenticate with it. A workspace gets spans exported only when a destination covers it and that destination is enabled. Check both conditions for the new workspace on the OpenTelemetry settings page.

Once a destination begins covering the workspace, give it time: the first spans from that workspace can take up to a minute to arrive. If certain requests still lack spans, inspect their `traceparent` header, because the API emits no span when its sampled flag is off.